**Claude Haiku 5.5 and the tiers above it**

Claude Haiku 5.5 sits at the low end of cost and capability among the newest models that Anthropic measured for its cost-optimization guidance. Above it, in rising order, come Claude Sonnet 5.5, Claude Opus 5.5 and Claude Fable 5.2, which is the frontier model. On Claude Platform, Claude Haiku 5.5 is the recommended first try when a workload is high in volume and its outputs can be checked.